# Where the Webhook Falls: Four Rivet Flows Compared

A webhook delivers an event to an application. In the Rivet scenarios described by the rivet-sdk skill of the partner-built Zoom plugin, from the anthropics/knowledge-work-plugins repository, the webhook opens some flows and closes others.

**Flows that begin with a webhook**

The Team Chat standup bot starts when a slash command enters the chatbot webhook. API work comes afterward: the bot asks Team Chat endpoints for channel and member lists, then posts or updates interactive message cards.

The multi-tenant event router also starts by receiving a webhook. It next resolves which tenant and which token context apply, executes the routed API action, and finishes by persisting audit and retry state. It may use one or several Rivet modules, and it keeps tokens and state in external stores.

**Flows that list webhooks last**

The ISV admin automation service is triggered from inside: its backend gets an internal request to create or update Zoom resources. Rivet endpoints wrap the REST calls, and webhooks then confirm the completion state. Its risks are an absent `accountId` or stale S2S (server-to-server) credentials, along with event and API schemas that mismatch across versions.

The Video SDK workflow lists session work first (creating, listing and managing), followed by the recording, BYOS and report endpoints. Reacting to session and recording webhooks is its third step. The skill cautions against ignoring field changes in the recording and BYOS endpoints after upgrades.